**I expected lower effort on Claude to fail a fixed set of hard questions that I could route to a higher setting. The failures keep changing. What's going on?**

Lowered effort doesn't fail fixed cases. The failures move from one eval run to the next, because shallower thinking fails wherever the margin is thin. A list of failing cases from one run describes that run, and the next one can fail elsewhere. For a cost-reduction search on a Claude app, this changes how the decision is made. Run the eval several times at the reduced effort and test for aggregate non-inferiority, meaning that overall quality across those runs is no worse than at the current setting. Per-case reads should never decide an effort cut.